Sofia's test suite takes a long time, and she worries that an agent running it inside her Claude Code job will be treated as frozen and restarted before the tests finish.

Her job is a dynamic workflow, a JavaScript script that orchestrates many subagents. Claude Code decides when to restart a silent agent using the stall window: the length of time it waits for output from the agent before ending the attempt.

Two kinds of waiting are left out of that count. Time an agent spends waiting on its own tool calls doesn't count, and neither does time spent waiting for a usage limit to reset. The agent runs Sofia's suite as a tool call, so the wait for the tests to finish doesn't use up the stall window.